**Q: Does Anthropic's Swift package put Claude on the device itself? And which Apple OS versions does it target? I build for watchOS too.**

A: Claude did not run on the device. The Swift package, released in beta on June 9, 2026, added Claude to Apple's Foundation Models framework as a server-side `LanguageModel`. What it shared with Apple's on-device model was the programming interface: you called Claude through the same `LanguageModelSession` API.

Your watch app was within scope. The listed platforms were iOS 27, macOS 27, visionOS 27, and watchOS 27 (beta). Factor the package's beta status into your release planning.